`.close()` is the method that manually closes a client in the Anthropic Python SDK. Calling it is optional, since the library by default closes the underlying HTTP connections whenever the client is garbage collected. A third way is to use the client as a context manager, which closes the HTTP client when the block exits. The `...` stands for the request's arguments.

```python
with Anthropic() as client:
    message = client.messages.create(...)

# HTTP client is automatically closed
```